`pricing.overrides`, the list of contracted-rate rows in a Claude apps gateway's `gateway.yaml`, can't hold two rows that name the same model for one upstream. Such a pair fails boot. The rule also catches two spellings of one built-in model: `claude-sonnet-4-6` and `us.anthropic.claude-sonnet-4-6` count as the same model when both rows point at the same upstream.